Getting a screenshot from a Model Context Protocol (MCP) tool in front of Claude takes a beta header on the Claude API request. Once it is sent, any images the tool returns are passed to Claude, and they also show up in the `mcp_tool_result` block of the response. Anthropic announced this for the MCP connector on December 18, 2026, as the beta feature images from MCP tools. The header is `mcp-client-2026-11-21`.